"If I leave the version out, does my helper always stay current?" asks a developer whose bakery-ordering agent hands invoices to a saved bookkeeping agent. It does not.

In Claude Managed Agents (beta, header `managed-agents-2026-04-01`), the saved agents that a lead may call go in a `predefined_agents` list of a `multiagent_20261001` block (a type that Amazon Bedrock doesn't support). Every reference by ID ends up pinned. The form of the entry decides how:

```python
{"type": "agent", "id": agent.id, "version": agent.version}  # a chosen version
{"type": "agent", "id": agent.id}                            # no version given
"agent_01J8XkN5uT3vHpLqRfWdY2"                               # shorthand: ID as a string
```

The first form pins the version that the developer names. The other two are equivalent, and they lock to whichever version is latest when the listing agent is created or when an update sends the list. Later bookkeeping edits are not picked up, and an update that omits the list keeps the existing pins.